**Our support team spends half the day on returns, and I'm curious what Claude gets to work with. What returns tools come with the AfterShip Post-Purchase plugin?**

For individual returns, the AfterShip Post-Purchase plugin gives Claude `list_returns`, `get_return`, `approve_return`, `reject_return`, `receive_return_items`, `resolve_return`, and `add_return_comment`. Return workflows have two tools of their own, `get_return_workflow` and `list_return_workflow`. According to the plugin's listing in the Claude marketplace, you can review return details by chatting, and Claude can move returns through approval, receiving, and resolution once you confirm. The listing adds that such actions always stay scoped to your organization and your own AfterShip role.